An orchestra's scheduling assistant reads a shared list of rehearsal-room capacities. The developer wants certainty that nothing the agent does can change those numbers, even briefly, and assumes the no-write setting covers it.

In Claude Managed Agents, that list would live in a memory store, which Anthropic hosts. With a self-hosted sandbox, where tools run in your own container, the SDK worker (`EnvironmentWorker` in Python, TypeScript or Go) downloads the store to `/mnt/memory/`. Setting it to `read_only` stops changes from being uploaded to Anthropic, and that is all it stops. The `bash` tool can still rewrite the local files, and later tool calls in that session read the rewritten version until the store next changes that memory.

To freeze the agent's own view as well, the developer has two options: disable `bash`, or mount the memory path read-only in the container.